**What hooks and MCP servers receive when Claude Code doesn't use the API key**

A key that Claude Code leaves unused isn't hidden from hooks or MCP servers. Take a signed-in developer on a computer that names its Enterprise Admin Console organization in the managed setting `allowedAdminConsoleOrgUUIDs`. Claude Code's requests go to the console's connection without the key. The hooks and MCP servers on that computer nonetheless get two variables: `ANTHROPIC_API_KEY` and `ANTHROPIC_AUTH_TOKEN`.